Effect, gradient, look, motion preset, scene template, and text animation are the six endings in a group of "apply" tool names on a Claude marketplace listing. Written in full, they are `picsart_media_apply_effect`, `picsart_media_apply_gradient`, `picsart_media_apply_look`, `picsart_media_apply_motion_preset`, `picsart_media_apply_scene_template`, and `picsart_media_apply_text_animation`. The shared prefix `picsart_media_` begins every tool name listed for the plugin they belong to, Picsart Media Studio.